`console.url`, the address where people open the console on a self-hosted Claude Managed Agents server, has two format rules. It must use `https`, and it must have no path. Plain `http` works only when the host is a loopback address or `localhost`. This value meets both rules:

```yaml
console:
  url: https://cma.example.com
```